"Regulatory Compliance" is the second safeguard area in Anthropic's Guidelines for Organizations Serving Minors. It makes each organization responsible for complying with all applicable child safety and data privacy regulations when minors interact directly with its products that incorporate Anthropic's API(s). The Children's Online Privacy Protection Act (COPPA) in the United States is given as an example of such a regulation.